An app that shows users how Claude reasoned has to ask for that text. Turning on adaptive thinking is not enough on Sonnet 5 and later, Opus 4.7 and later, or the 5, 5.1 and 5.2 versions of Fable and Mythos, because these models leave the thinking text blank unless the request opts in. In the Claude API Java SDK the opt-in is the display setting, with the value `SUMMARIZED`.

```java
.thinking(ThinkingConfigAdaptive.builder()
    .display(ThinkingConfigAdaptive.Display.SUMMARIZED)
    .build())
```